**Where does `auto` go in the config? Or is it on already?**

In the Claude API, no Claude Managed Agents (beta) toolset uses `auto` by default, so you turn it on yourself. `auto` is the permission policy that lets the server allow, deny, or ask about each tool call. Set `permission_policy` to `{"type": "auto"}` in the place that matches the scope you want:

- a toolset's `default_config`, for the whole toolset
- a `configs` entry, for one tool
- a custom tool's own definition

Both the agent toolset and MCP toolsets accept it. A whole-toolset entry in Python:

```python
{
    "type": "agent_toolset_20260401",
    "default_config": {"permission_policy": {"type": "auto"}},
}
```

Amazon Bedrock differs: a toolset sent with no policy gets `auto`, or `always_ask` where `auto` isn't available.